**When do I turn `setup.skip` back to `false` for an MCP tunnel on Argo CD?**

*We use our own CA with the Claude Enterprise MCP tunnel stack and set `setup.skip: true` after the first sync. I took that as permanent. Is it?*

It's the normal state, but four situations call for running the setup component again:

- You have a new CA (certificate authority). Do it at the sync that replaces the CA.
- You deploy to a new cluster.
- The Secret that the setup component created has been lost.
- The tunnel ID or domain is new. Do it at the sync that corrects a wrong domain or ID.

In each case, run one full Argo CD sync with `setup.skip: false`, and afterward set the value back to `true`.